An analytics dashboard runs a Claude Managed Agents session, one run of an agent with its own container, to produce chart data. The developer wants to show only the files from that run. She knows that the Files API is out of beta and needs no beta header, so she plans to filter `files.list` by the session's ID and send nothing extra.

This case is an exception to that rule. Filtering `files.list` by `scope_id` requires the Managed Agents beta header `managed-agents-2026-04-01`. The Anthropic SDK adds that header on groups such as `client.beta.sessions.*`, but `client.beta.files` does not add it. She has to supply it on the listing call herself: through `betas: ["managed-agents-2026-04-01"]` in the SDK, or as `anthropic-beta: managed-agents-2026-04-01` on raw HTTP.